**I manage a channel for Claude Tag. Where do my permissions stop?**

*They made me channel manager for our team's Slack channel, and I can't add a domain to the bundle I made.*

That limit is expected. A channel manager, an Enterprise role, can create an access bundle for an assigned channel and edit that bundle's connections and plugins, but not its repositories, domains, or instructions. You can edit the channel's own instructions and default model. From the channel's `Configure` page you can also edit repositories, as long as your own GitHub account is an admin of them.

Organization and workspace settings are read-only for you, and you can't pair a workspace. For the domain, ask an Owner or a Claude Tag admin, since both can manage access bundles.